**Every seat in the Claude for Government Breakdown tab shows a spend figure next to its usage, right?**

No, there is an exception. Anthropic-managed seats show usage but no spend. The Breakdown tab, which is in beta, is where Organization Owners in Claude for Government see usage and estimated spend by member, product, and model. For a seat that is Anthropic-managed, the usage part of that picture is present and the spend part is not. An Organization Owner who finds activity with no spend figure on such a seat is seeing the behavior that Anthropic described in its Claude changelog entry of Dec 17, 2026.